**Q: Hi, I'm fairly new to Claude.ai. A colleague told me about a skill that converts lab instrument files to Allotrope format. How do I add it to my own account?**

That's the `instrument-data-to-allotrope` skill, and an individual Claude.ai user adds it by uploading a ZIP file:

1. Download the skill's ZIP file.
2. Open skills in Claude and select Add.
3. Choose the upload option.
4. Select the ZIP file that you downloaded.

Should skills or the Add option be missing in step 2, search Settings for "Code execution" and make sure it's turned on. If your account is on a Team or Enterprise plan, contact your team admin about it.